**Where an agent's saved notes live**

Tomás builds a trip-planning agent for a cycling tour company. He assumes that he must write custom "save note" and "load note" tools before the agent can remember a rider's preferred daily distance.

Claude Managed Agents already gives the notes a place. A memory store is a named container for text files. When a store is attached to a session, it appears as a directory inside the agent's environment, the container that the agent runs in, at `/mnt/memory/{store-name}`. Claude reads and writes files there with its standard file tools, which come with the built-in agent toolset.

For example, a store named "Shopper Preferences" is mounted at `/mnt/memory/shopper-preferences`, and a note can be saved as `/mnt/memory/shopper-preferences/preferences.md`. Tomás can attach a store for each rider and skip the custom tools. Memory stores are in public beta, so the API may change before general availability.